Before writing any resources, a developer at a robotics manufacturer drafts a list of prerequisites for managing Claude's Slack setup as code. Her list includes finding a way to inject a custom beta header into Terraform's requests.

That item can go. The Anthropic Terraform provider sends the `experimental-claude-tag-2026-10-21` beta header itself. Three things remain. The company needs a Claude Enterprise organization, because the beta Claude Tag API is available only to those. The provider block needs that organization's ID:

```hcl
provider "anthropic" {
  organization_id = var.enterprise_organization_id
}
```

The provider also needs an Enterprise Admin API key for the same organization. If the key belongs to another organization, the organization pin stops the provider. The Claude Tag API's setting values, rate limits and error codes still apply when the requests come from Terraform.